A pure field-to-field copier at an aquarium operator leaves the version, vendor, product, stored time and profile list empty on converted Anthropic events, because nothing in the incoming record matches them. For Security posture activities from the Compliance API, these attributes of the Open Cybersecurity Schema Framework (OCSF) 1.6.0 mapping have no activity field. The pipeline sets them itself.

Three are constants: `metadata.version`, `metadata.product.vendor_name` and `metadata.product.name`. `metadata.logged_time` is the time at which you stored the activity (`stored_at`), in milliseconds since the Unix epoch. `metadata.profiles` gets `host`, the OCSF profile (an optional attribute set) that carries `actor`.

```json
"metadata": {
  "version": "1.6.0",
  "profiles": ["host"],
  "logged_time": 1794495910000,
  "product": { "vendor_name": "Anthropic", "name": "Compliance API" }
}
```

The `logged_time` shown is a sample value; the others are fixed.